A pharmacy-counter training simulator builds its prompt with the trainee's name and the day's scenario at the top, followed by pages of role-play rules that never change. Prompt caching on the Claude API is doing little for it.

The cache works on a prefix, the opening stretch of the prompt. A cache-friendly layout puts static content first and whatever varies after it. Here the role-play rules move to the start, and the trainee's name and scenario follow them, so that the unchanging part forms the prefix that calls can read from the cache.

The reordering has a side effect. The model now sees a different prompt than before, even though the words are the same. Before releasing the new layout, the developer runs the simulator's eval, its set of scored test cases, to confirm that the quality of the role-play holds.